A running-shoe reseller keeps generating a picture of a model holding a trainer in one hand. The first result has six fingers, and in the second the hand floats free of the arm.

The QuickDesign skill, in the `quickdesign` plugin of anthropics/claude-plugins-community, warns that Nano Banana 2 hallucinates hands and wrists when a subject holds a partially occluded prop, meaning an object partly hidden from view. It lists severed wrists, six-finger grips, floating hands and props phasing through fingers. Three of its mitigations change the prompt. When a single-hand grip keeps failing, switch to a two-hand pose, which the skill says the model handles far more reliably. Add explicit contact verbs, such as "palm wrapped around the heel, fingers gripping the toe". Add an anatomy guard clause as well: "exactly five fingers per hand, no extra digits, anatomically correct hands and wrists".